**Claude Academy admin guides**

The admin guides on Claude Academy are for admins and IT staff who are rolling Claude out to their organization. They address three areas: identity, governance, and enablement. The Claude product page points to them under the heading "For admins and IT." That page also lists a tutorial titled "Claude Enterprise Administrator Guide," which runs 20 minutes.